**Correct tool call for starting an eval round in `/claude-api hillclimb`?**

Use one `Bash` call whose command is the eval command itself, with these two settings:

```
run_in_background: true
timeout: 7200000
```

The `timeout` is in milliseconds and has to cover the entire run. The value shown is normally the most you can set, so a shorter eval can use less. Leaving `timeout` out is risky, because a background command without one may be stopped after 30 minutes. A completion notification arrives when the runner exits. Should the runner hit its limit, launch the same command again and it resumes. The exception is a one-shot headless `-p` run, where the eval belongs in the foreground.